**Long advice despite a small request limit**

Advice from a higher-intelligence model can run to thousands of tokens even when the surrounding Messages API request sets a modest output limit. The reason is that the request's top-level `max_tokens` leaves the advisor's output unbounded, and that output is what the advisor spends most on. The fix is a second, separate `max_tokens` placed in the definition of the advisor tool (`advisor_20260301`, in beta). Developers on Managed Agents cannot apply this cap, because the `advisor` setting in the `multiagent` block offers no `max_tokens`.